`Request rejected (429)` in Claude Code means that your API provider, gateway, or proxy is limiting requests.

```text
API Error: Request rejected (429) · this may be a temporary capacity issue. If it persists, check https://status.claude.com.
```

The last sentence says where to check service health, and it changes with the provider. Configurations for Amazon Bedrock, Google Cloud's Agent Platform, and Microsoft Foundry name that provider's service status in place of the Anthropic status page. With a custom `ANTHROPIC_BASE_URL`, the sentence names the gateway host.